**How are the Picsart Media Studio tools named, and which ones have "apply" in the name?**

The tools listed for Picsart Media Studio, a plugin in the Claude marketplace for creating, editing, and rendering videos and images, all carry the prefix `picsart_media_`. Six of the listed tools have "apply" in their names:

- `picsart_media_apply_effect`
- `picsart_media_apply_gradient`
- `picsart_media_apply_look`
- `picsart_media_apply_motion_preset`
- `picsart_media_apply_scene_template`
- `picsart_media_apply_text_animation`

Two of those names echo the plugin's description, which mentions built-in templates and looks among the things it uses when turning plain-language requests into editable scenes. The listing gives the tool names without their parameters.